**Got a 403 registering a tunnel cert. How do I tell which error it is?**

My call to the Claude Admin API's tunnel certificate endpoint came back 403 and my handler only logs the status.

**Answer:** Read `error.details.error_code` in the response body. Create Tunnel Certificate (`POST /v1/organizations/tunnels/{tunnel_id}/certificates`) has one error code listed specifically for it, `sandbox_egress_restricted`, which arrives with HTTP status 403.

The status alone doesn't settle it, because this method, like any other, can also return the API's general HTTP errors. Log the `error_code` value along with the status so you can see whether `sandbox_egress_restricted` is what you received. The endpoint itself is in beta and deprecated. It will be removed after a migration window, and new integrations should use `/v1/tunnels` on the Claude API.